**EDEN and BaseData: the model behind a Claude connector**

EDEN by Basecamp Research is a connector listed in the Claude marketplace. Its stated purpose is to design antibiotics and prioritise vaccine targets against drug-resistant pathogens, and it is for research use only. The connector takes its name from the model it gives Claude access to. EDEN is a biological foundation model, which Basecamp Research describes as its frontier model of that kind.

The model was trained on a dataset called BaseData. Basecamp Research calls BaseData the world's largest biological dataset and gives its scale in four figures: over 10 billion novel genes, more than a million species, 200+ sampling expeditions and 30+ countries. The genes come from those species, which were collected on those expeditions.

Basecamp Research also makes a statement about how the material was obtained. According to the company, every BaseData sequence is collected under informed-consent and benefit-sharing agreements, and each sequence can be traced to collection permits specific to a country.

Through the connector, Claude can reach two of EDEN's capabilities. The first, EDEN-AMP, handles antibiotic design, with AMP standing for antimicrobial peptide. The second, EDEN-Immunogenicity, handles vaccine target prioritisation. These two match the two halves of the connector's purpose: EDEN-AMP addresses the design of antibiotics, and EDEN-Immunogenicity addresses the choice of vaccine targets. The research-use-only condition covers both of them.